**The hidden-comment refusal is not guaranteed to repeat**

The refusal that claude.ai's Security posture page gives for a comment your organization cannot see does not always recur. The page can refuse a second save, but in some cases it accepts one. An accepted save can delete the hidden comment without displaying it first. For that reason you should not repeat the save, and you should not ask another member to attempt it.